**What is the Crustdata plugin in the Claude marketplace for?**

Crustdata: B2B Contacts, Prospecting & Recruiting is a plugin listed in the Claude marketplace on claude.com. It provides people search and contact enrichment, which means finding people and filling in their details. The plugin is aimed at four kinds of work: sales prospecting, lead generation, recruiting and candidate sourcing. The data it supplies covers B2B (business-to-business) contact data, company data, funding and job changes, and that data can be requested by CRM list or by LinkedIn URL.